**Q: I work in fintech and mostly make charts. My design Skill for Claude is pretty general. Is it worth specializing?**

Yes. Deepening a Skill's vocabulary in a specific area, or adding your own quality standards and specific examples to its instructions, helps Claude understand your desired output more clearly. A Skill is a package of instructions and reference files, and you can ask Claude in conversation to expand it. For chart-heavy work, request data visualization techniques covering chart styling, dashboard layouts and ways to make numbers more visually compelling. For your industry, ask Claude to add industry-leading financial design exemplars to the Skill's reference library, the file of design examples that Claude consults for direction.